Which Claude API feature sets rules for a parameter called `budget_tokens`, and where are those rules written down? A developer reviewing code that passes this parameter is looking at extended thinking. The current requirements for the value, the list of extended thinking parameters and worked examples are all at `https://platform.claude.com/docs/en/build-with-claude/extended-thinking.md`. Because that URL ends in `.md`, fetching it with `curl` or a web fetch tool returns Markdown.